**Code review: alerting on AWS credential failures in a Claude Code job**

The job runs Claude Code in non-interactive mode with `-p` and saves its output to `run.log`. The proposed alert is:

```bash
if grep -q "API Error: AWS default-chain credential resolve timed out" run.log; then
  echo "credential problem"
fi
```

**Comment 1: the pattern matches the old wording.** That exact string is how the message read before v2.1.267. From v2.1.267 a prefix sits between `API Error:` and the detail:

```text
API Error: Could not load AWS credentials · AWS default-chain credential resolve timed out. Check or refresh your AWS credentials and try again.
```

Matching only `AWS default-chain credential resolve timed out` catches both forms.

**Comment 2: the timeout is one cause among several.** Claude Code prints `Could not load AWS credentials` when the AWS credential provider chain yields no usable credentials on the machine, and `Could not load Google Cloud credentials` when Google application default credentials fail in the same way. No request reaches the cloud provider in either case. An alert named "credential problem" should cover the wider family.

**Comment 3: a structured code exists.** With `-p`, and in the Agent SDK, these load failures carry the structured error code `cloud_credential_error`, which avoids dependence on message text. Check the installed version first. Before v2.1.267 the code was `server_error` or `unknown`, and the message held only the detail text after `API Error:`.

**Comment 4: older installs give no timeout error to match.** Before v2.1.207, a stalled AWS chain didn't fail the request. It left the request waiting indefinitely, so the timeout message never appeared.